**The scheduled digest in commerce-agents**

Anthropic's commerce-agents GitHub repository includes a merchant agent that can report what in a store needs attention. The script `merchant-agent/managed-agents/scheduled-digest/run_morning_digest.py` produces that digest with no operator present. It takes a single `MerchantAgent` turn on `merchant_agent_runtime`, which is the Messages API runtime, and asks what needs attention today. As shipped, it works over the mock merchant from the retail example.

A run prints two things: the agent's reply and the `present_digest` payload. Adding `--out FILE` also saves the whole result as JSON, made up of the prompt, the text, the digest and any other components.

```bash
python merchant-agent/managed-agents/scheduled-digest/run_morning_digest.py --out digest.json
```

Three environment variables define the session that the script runs as:

| Variable | When it is not set |
|---|---|
| `MERCHANT_ID` | `acme-retail`, the mock example merchant |
| `MERCHANT_OPERATOR` | `scheduled-digest` |
| `MERCHANT_TIMEZONE` | The machine's local date counts as today |

An unattended run is limited in what it can do to the store. The config that `run_morning_digest.py` builds leaves `require_host_approval` switched on, and the session begins with nothing approved. The agent can therefore stage a change, meaning prepare it for approval, but a repeat run of the digest never applies one.